The Anthropic account team is your first contact before linking a cloud account in three data retention situations. The first is that the account already has zero data retention (ZDR). The second is that it has a data retention exemption. The third is that your organization offers ZDR to its end customers. Linking here means proving that you administer an AWS account, Google Cloud project, or Azure subscription, so that Anthropic programs can apply where you use Claude.